Answering the company questions once is enough across the claude-for-legal plugins from Anthropic. When privacy-legal is the first plugin a user sets up, its cold-start interview asks them and saves the answers following the template `references/company-profile-template.md` in the plugin root. When the answers were saved earlier, the interview instead displays a one-line confirmation, accepts "update" as a request to change the details, and on confirmation goes straight to the plugin-specific questions. The file that makes this possible is the shared company profile, `~/.claude/plugins/config/claude-for-legal/company-profile.md`.